**Q: IDs make sense for issues and customers, but my MCP server holds throwaway things like a browser context. Aren't handles only for durable records?**

They also work for short-lived state. According to SEP-2567, the Model Context Protocol proposal created 2026-03-11, explicit state handles (identifiers that a creation tool returns and later calls accept) can be adopted for less-persistent objects such as a browser context or an in-progress cart. A server can give the created object a limited lifetime, limit its discoverability to the principal that created it, or do both.

The division of responsibility is the same as for durable records. The server owns the state, the client holds only a name for it, and authorization is checked on every call.